# Decision guide: turn a Claude connector off, or disconnect it?

A connector gives Claude access to an outside service, such as an issue tracker or a calendar. There are two ways to stop Claude from using one, and they do different things.

**Turn the toggle off when you want a pause.** A connected connector is available on the web, desktop and mobile, and its use is chosen conversation by conversation. In a new or existing chat, select **+** in the message box, find the connector under **Connectors** or **Plugins**, and switch its toggle off. Claude then stops using the connector in that conversation. Outside a project, there is a second effect: your new chats also start with the connector off, and that lasts until you turn the toggle on again.

**Disconnect when you want Claude signed out.** The toggle leaves the connection in place. Claude remains signed in to the service on your account, and you can switch the toggle back on later. Signing Claude out of the service entirely requires disconnecting the connector.

| What you want | What to do |
|---|---|
| Keep Claude from using the service in this chat | Turn the toggle off under **+** |
| Use the connector again after a pause | Turn the toggle back on |
| Restore it in new chats after switching it off outside a project | Turn the toggle back on |
| End Claude's sign-in to the service | Disconnect the connector |